**Briefing: credentials and access in AnythingMCP**

*Subject.* AnythingMCP, available in the Claude marketplace, connects Claude to business APIs as MCP (Model Context Protocol) tools. This briefing covers whose credentials it uses, who sets Claude's reach, and which tools Claude is given.

*Example systems.* Among the payments and finance connectors are Mollie, GoCardless, Adyen, Wise, Stripe, Bundesbank and VIES VAT validation. On the CRM and sales side there are Pipedrive, Zoho, Close, Attio, Apollo and HubSpot.

*Credentials.* The AnythingMCP listing states "Your credentials stay yours". By its account, every call runs with API keys or OAuth tokens that the user configured and takes place inside the user's own workspace. There is also an audit log, kept per tool.

*Scope of access.* The user decides during sign-in exactly which MCP servers Claude may reach. That decision can be changed at any time, or revoked, and the user does not have to reconnect to do so.

*Tools exposed.* Claude gets eight tools from AnythingMCP. Two have names that separate reading from writing: `anythingmcp_run_read_tool` and `anythingmcp_run_write_tool`. The other six are `anythingmcp_search_tools`, `anythingmcp_describe_tool`, `anythingmcp_list_connectors`, `anythingmcp_get_workspace_guide`, `anythingmcp_get_configuration_url` and `kg_how_to_obtain`.